**Q: I keep hearing about "hooks" in Claude Code. What are they, and do they only work in the terminal?**

A hook in Claude Code is something you define that executes automatically at a specific point in Claude Code's lifecycle, such as before a tool call or when a session starts. It can take five forms: a shell command, an HTTP endpoint, an MCP tool call, an LLM prompt, or a subagent. You don't trigger a hook by hand, because Claude Code runs it when the lifecycle point arrives.

Hooks are not limited to the terminal. They run in the terminal, in the IDE extensions, in the Desktop app, and in cloud sessions.